**Q: What if the model never calls my cleanup tool? State just leaks?**

That risk is acknowledged in SEP-2567 (created 2026-03-11), the Model Context Protocol proposal that replaces sessions with explicit state handles, meaning server-minted IDs that the model passes between tool calls. A model might forget to call `destroy_basket()`. The proposal's answer is a documented durability policy, for example "baskets expire after 24h idle". MCP servers already rely on TTL-based (time-to-live) expiry for cleanup, so this is the same mechanism made explicit. The proposal's non-normative server guidance recommends putting the policy in the description of the `create_*` tool, where the model can see it when it decides to create state:

```
returns a basket_id; baskets expire after 24h idle
```